`networkPolicy.egress` groups the values of the Claude Enterprise MCP tunnel Helm chart that limit the tunnel pods' egress, meaning their outbound connections. Setting `enabled` to `true` turns the limit on, provided that the cluster's network plugin enforces NetworkPolicy. The `mcpServers` list beside it allows all pods in the release's namespace while it is empty. That default ends with the first entry, after which each server you route to must be listed, even one in the same namespace.

```yaml
networkPolicy:
  egress:
    enabled: true
```